Porting a raw HTTP call from the Claude API to Claude Models on Google Cloud (Anthropic managed) changes how the caller proves its identity. The `x-api-key` header is dropped. In its place, each request presents a Google OAuth 2.0 access token, placed after `Bearer` in an `Authorization` header. That token carries Google's cloud-platform scope, written in full as `https://www.googleapis.com/auth/cloud-platform`.